# Glossary: Claude products that involve AWS

**Claude Platform on AWS.** The Claude API platform, billed through AWS Marketplace and managed in both the Claude Console and the AWS Console. It is a commercial integration for access and billing through an AWS account. Anthropic operates the service, and Claude models run on Anthropic-managed infrastructure. AWS contributes three things: the authentication layer (SigV4 or API key), access control based on IAM, and Marketplace billing.

**Claude in Amazon Bedrock.** An AWS-native service that is managed in the Amazon Bedrock console and billed as AWS service usage. It has two offerings, `bedrock-mantle` and `bedrock-runtime`.

**Claude Enterprise procured through AWS Marketplace.** A claude.ai plan, meaning a plan for the Claude chat product. It shares a purchasing channel with Claude Platform on AWS but is a different product and is not an API platform. Administrators manage it at claude.ai, and its account and migration behavior differ from those of Claude Platform on AWS.

**Direct Anthropic account.** The first-party Claude API and claude.ai plans, billed by Anthropic. These are managed in the Claude Console and at claude.ai.

**Claude Console.** The console at `platform.claude.com`. Customers of Claude Platform on AWS get to it through the AWS Console.

**Bedrock Console.** The console for both Amazon Bedrock offerings, `bedrock-mantle` and `bedrock-runtime`.

The first four entries are the four distinct products through which Claude is available. Two of them are bought through AWS Marketplace, so the word "Marketplace" alone does not identify a product.